Lifesight's connector for Claude lists eight budget-planning tools:

```
get_current_budget_allocation
compare_budget_scenarios
start_budget_optimisation
get_budget_optimisation
save_budget_plan
get_saved_plans
request_plan_promotion
get_approval_status
```

The two optimisation tools are spelled with an "s". Lifesight notes that the connector's planning actions do not transfer money, make payments or change spending on advertising platforms, and that making a plan the workspace default requires separate human approval inside Lifesight.